**What makes a PHP class a schema for Claude structured outputs?**

*New to this. I want Claude's reply to match a JSON shape that I define as a PHP class. What does the class need?*

In the Anthropic PHP SDK, a structured output schema class has two pieces. It implements the interface `Anthropic\Lib\Contracts\StructuredOutputModel`, and it uses the trait `Anthropic\Lib\Concerns\StructuredOutputModelTrait`. A minimal one looks like this:

```php
use Anthropic\Lib\Concerns\StructuredOutputModelTrait;
use Anthropic\Lib\Contracts\StructuredOutputModel;

class Address implements StructuredOutputModel { use StructuredOutputModelTrait; public string $street; }
```

Watch the namespaces: the interface lives under `Contracts` and the trait under `Concerns`. The SDK then maps the native PHP 8 property types to JSON Schema, so `$street` becomes a `"string"`. Because it isn't nullable, it is also a required field.